**Q: Should my chat bridge disable the text box until the agent replies? I'm forwarding messages to Claude Managed Agents (beta) and worry about overlapping sends.**

Leave it enabled. The server queues user events and processes them in order, so your bridge can forward each rapid follow-up as it arrives, without waiting for a response.

Two states need handling. With `stop_reason: requires_action` a call is waiting on your client, and with `budget_reached` the session is paused at its budget. In both, only settle events are accepted (`user.tool_confirmation`, `user.tool_result`, `user.custom_tool_result`, `user.interrupt`), and a `user.message` gets a 400. If you use async tools, a session that is waiting on you usually does accept the message. Hold the user's text or show a notice while either state blocks it.